**Q: Before I bother installing anything, can I find out whether mods are even allowed to run in my Claude Code setup?**

Yes. In your shell, go to a directory that doesn't contain a mod and run:

```bash
claude plugin test
```

No session and no installed mod are required. If the output includes `no hooks module to load`, mods can load; the command simply found nothing to test in that directory.

There is one blind spot. An organization can set `allowManagedModsOnly` to allow only its own mods, and `claude plugin test` doesn't report that setting. With it in place, Claude Code refuses a mod that you install yourself and gives a message explaining why, even though the test looked fine.